**Worked Example: From a Long List to Outreach Contacts with the Grasp Plugin**

The Grasp plugin in the Claude marketplace provides workflows for deal work, powered by Grasp's company lookup, table creation, import, buyer, transaction, table enrichment, contact and market research tools. This example follows an analyst who is looking for possible acquirers of a company and makes three requests, each matching a different Grasp skill.

**Request 1: "Build a long list of potential acquirers."** This fits creating-tables, the skill for finding, building, generating, sourcing, mapping or importing a long list, also called a source universe. Acquirers are one kind of entry that such a list can hold. The others are companies, targets, peers, competitors, buyers, investors and M&A or deal transactions.

**Request 2: "Rank this table and give me the top ten."** The analyst now has a Grasp table and wants it narrowed, which is the job of screening-and-shortlisting. That skill turns Grasp tables or universes into qualified, prioritized, ranked or top-N outputs, and here N is ten. Besides acquirers, it works across companies, buyers, targets, peers, competitors, investors or deals.

**Request 3: "Get work emails for the CEOs and CFOs of these ten."** With a selected set of companies in hand and an explicit request for people to reach, the task matches finding-contacts. This skill is used when the user explicitly asks for person-level outreach contacts for a selected set of Grasp companies or buyers. The analyst could also have asked for phone numbers, person LinkedIn profiles, or founder or owner contacts.